**`ccr_agent_proxy_provisioning_credential_rejected`**

`ccr_agent_proxy_provisioning_credential_rejected` is the Activity Feed event for rejecting a Claude Tag credential that a person submitted for approval through a setup link in claude.ai. Its counterpart for an approval is `ccr_agent_proxy_provisioning_link_enabled`. The submission has its own event, `ccr_agent_proxy_provisioning_link_submitted`. The rejection event's name contains `credential`, whereas the other two contain `link`. The Claude Tag API is in beta and available to Claude Enterprise organizations only.